One request format covers both Anthropic's document packages and the ones your team writes. Code that builds Messages API calls on the Claude API therefore needs no separate branch for pre-built versus custom Agent Skills. For every Skill the request should make available, it supplies a `type` and a `skill_id`, and those pairs go into the list named `container.skills`. Include the code execution tool alongside it, because its container is where Skills run.